# Reference: five ways to add a plugin to Claude Tag

A plugin packages skills, which are reusable instructions, for Claude Tag in Slack. The place where it is added determines where it applies. The admin pages mentioned here are in **Organization settings > Claude Tag**.

**For all of Slack.** Under **Claude's access**, open the **Skills and plugins** tab and click **Add**. Pick the plugin or skill, then click **Add** again. Its page, opened from the same tab, offers **Assign access** for narrowing it later.

**For everywhere a bundle applies.** Open the bundle's page, click **Add** under **What's in it**, and choose **Plugin**.

**For one workspace or channel.** On that place's page, click **Add** under **Claude's access** and select **Plugin** or **Skill**. Pick the item in the dialog and click **Add**. The dialog shows what is already on the **Skills and plugins** tab. Searching the rest of the organization's library is open to an Owner, and to a Claude Tag admin whose custom role sets **Libraries** to **Can view** or **Can manage**. They enter the name in the search box and look under **More from your organization's library**.

**With a connector.** Some connect forms show a checkbox to include the service's plugin. Leaving it selected adds the plugin along with the credential.

**At a member's request.** A channel member can ask Claude for a plugin that is available to the organization, either in the channel or from the channel's Configure page. Claude proposes the change and waits until someone in that channel selects **Confirm**. This route is closed when **Channel member edits** is set to **Block**.

Sessions in the channels where a plugin is added pick it up automatically.